**Where should I send a budgeted request to Claude Mythos Preview?**

*New to all this. My company mostly uses Google Cloud, but I want to try Mythos Preview with a set amount of thinking tokens.*

Send it to the Messages API on the Claude API. Extended thinking, the legacy feature that sets that amount with `budget_tokens`, lists Claude Mythos Preview there only. Neither Google Cloud offering lists it, and the same goes for Amazon Bedrock, Claude Platform on AWS and Microsoft Foundry. In the Python SDK:

```python
client = anthropic.Anthropic()

response = client.messages.create(
    model="claude-mythos-preview",
    max_tokens=16000,
    thinking={"type": "enabled", "budget_tokens": 10000},
    messages=[{"role": "user", "content": "Plan a three-step data migration."}],
)
```

The budget must be at least 1,024 tokens and below `max_tokens`. Adaptive thinking is the recommended choice on any model that accepts both modes.